Before quoting a client for an integration, a freelance consultant named Tomás wants to know how large Zoom's interface for short recorded videos is. A rough count of calls would tell him whether this is a small wrapper or a long project.

The Clips reference in the partner-built Zoom plugin for Claude supplies the numbers. It lists 13 endpoint operations for the Zoom Clips API, spread over 11 path templates and grouped under 7 tags. Clips has 3 operations, Collaborator 1, Comment 2, Download 1, Single 1, Transfer 2 and Upload 3.

Operations outnumber path templates because two paths serve two methods each. `/clips/{clipId}` accepts both GET and DELETE, and so does `/clips/{clipId}/collaborators`. Tomás can scope his estimate by tag, for example by pricing the 3 Upload operations separately from the 2 Transfer operations.